**Relabeling tickets leaves no deliverable to grade**

An agent that relabels and closes tickets in an issue tracker changes records somewhere else and hands back no artifact. In Claude Managed Agents, that kind of run does not take the outcome-and-rubric kickoff (`user.define_outcome`) meant for single deliverables. Two other job shapes sit in the same group: a session that is a conversation, and an agent that fields one question or request after another. All three are started by sending `user.message`.